**Letting the Anthropic SDK exchange and refresh federated tokens**

An Azure Kubernetes Service workload holding a Microsoft Entra token does not have to call Anthropic's `POST /v1/oauth/token` or refresh the Claude API access token by hand. The Anthropic SDK does both once it is told where the identity token comes from, and if the option takes a provider, each refresh invokes it anew. In Go that option is `option.WithFederationTokenProvider()`, in Java `IdentityTokenConfig`, in Rust `.identity_token()`, in C# `IdentityTokenProvider`, in PHP `identityProvider`, in TypeScript `identityTokenProvider`, and in Python `identity_token_provider`.